**Q: I assumed `awsCredentialExport` was a fallback that only fires when my existing AWS credentials have gone bad. My credentials are valid, yet Claude Code runs my script anyway. Is that a bug?**

It's expected. When `awsCredentialExport` is set, Claude Code always runs that command, without checking your ambient AWS credentials first. The command prints credentials as JSON, and Claude Code uses them for Amazon Bedrock.

The behavior you had in mind belongs to a different key, `awsAuthRefresh`. With that one, Claude Code checks the current credentials against STS first and runs your command, such as `aws sso login`, only when the check fails. Pick `awsAuthRefresh` if your refresh flow writes to the `.aws` directory, and `awsCredentialExport` if it prints credentials instead.